**App status Testing opens one exception in Linked billing**

**Testing**, as the status of a Claude Platform OAuth app, matters to an organization that Anthropic has limited to billing customers, meaning every model request must bill a linked user profile. During **Testing**, that organization can bill a user profile (the record standing for a customer) that is linked to the organization owning the app. Under any other status, the Claude API answers those same requests with `linked_billing_required`. Linked billing, the feature involved, is in beta.